Grace teaches a programming workshop and wants students to watch Claude Code do each step in the main conversation. Typing "please don't hand this off" at the start of every demo has grown tiresome.

A permission rule replaces that habit. Claude starts subagents, the specialized assistants that work in their own context windows, with the Agent tool. Adding the tool name `Agent` to the `permissions.deny` array stops Claude from using that tool to start subagents. The block covers built-in subagents and also any custom subagents Grace has written.

If that is too broad, say she objects to only one built-in subagent and wants to keep her custom ones, she can add a deny rule for that specific subagent instead. Claude then can't start that one with the Agent tool.